The recommendation that Anthropic's single agent loop kit makes after the baseline run covers spending as well as the change itself. Alongside the first change it proposes for the multi-agent system, Claude gives a token estimate for each eval run that change needs. The purpose is that a single answer from the person covers both the change and those runs.